A developer building a homework-feedback tool wants each agent session limited to five dollars. He enters `"5"` as the amount, and sessions pause almost as soon as they begin.

The unit is the problem. In Claude Managed Agents (beta), a session budget caps spend at public list prices, and its `max_list_cost.amount` field is a whole number of US cents written as a string. His `"5"` meant five cents.

| Value of `max_list_cost.amount` | Cap |
| --- | --- |
| `"5"` | $0.05 USD |
| `"125"` | $1.25 USD |
| `"500"` | $5.00 USD |

He should send `"500"`, in quotes and with no decimal point. The field name varies by SDK language: it is `maxListCost.amount` in Java and PHP, and `MaxListCost.Amount` in C# and Go. The budget has to be set when the session is created, because a session created without one cannot be given one later.